**Q: New to this. When does the clinical-trial-protocol skill figure out how many participants a trial needs, and how does it get the number?**

The timing is fixed in Step 4 of the skill, found in Anthropic's anthropics/healthcare repository: the sample size calculation has to happen before Section 9 of the protocol is generated. Two things go into it. Claude is told to ask you for the statistical parameters, and then to run the calculator script `scripts/sample_size_calculator.py` with them. The results are meant for Section 9.2, Sample Size Determination. Keep in mind the README's disclaimer that generated protocols do not replace a professional biostatistician's review.